Sellers who want their multi-channel commerce and affiliate operations inside Claude can find a plugin described for that purpose in the Claude marketplace. It is aimed at businesses selling on TikTok Shop and carries the tagline "List, sync & grow your TikTok Shop business". The plugin's name is AfterShip Channels for TikTok Shop.